Sign in with Claude leaves account matching and merging to the developer, who decides how both are done in the app. The beta feature comes with one rule about email: an address should be treated as verified only if Claude marks it as verified. An app can ask for a person's email address, but receiving one is not enough to consider it verified.